**`ant messages create` with and without `--stream`**

`ant messages create` is the `ant` CLI command that sends a request to the Claude Messages API. It takes `--model` for the model ID, `--max-tokens` for the token limit and `--message` for the message to send. Adding `--stream` next to those options makes the command stream its response. For Claude Opus 5.6:

```bash
ant messages create --stream \
  --model claude-opus-5-6 \
  --max-tokens 1024 \
  --message '{role: user, content: "Hello"}'
```